When the commerce-agents shopping agent runs through the Claude Code CLI, two things are kept from altering what the model receives. A shopper's message is sent unchanged, because `verbatim_prompts` is set and file mentions are disabled. And no `CLAUDE.md` located above the working directory is loaded as extra context. Both settings are applied by the same function, `make_options`, in the `shopping_agent_sdk` package of Anthropic's `anthropics/commerce-agents` repository.